**Troubleshooting a model sweep: symptoms, causes and fixes**

These failure modes come from the sweep guide of the eval-audit-and-sweep Claude Code skill ("Picking the Right Model" workshop, anthropics/cwc-workshops). A cell is one model-and-parameters combination in the grid.

| Symptom | Cause | What the guide advises |
|---|---|---|
| Opus 4.7 rejects requests, or cells on older models are mislabelled | LiteLLM's generic `reasoning_effort` kwarg maps to the legacy `thinking.type.enabled` form | Send native Anthropic parameters, and re-check the extended-thinking and effort docs, as this surface has moved between releases |
| Trials cover different tasks | The seed controls task selection | Read the harness code before varying the seed; if selection is seed-dependent, hold it fixed and use `--num-trials` |
| Cells cannot be compared | Tasks or conditions varied | Pin a seed or task-ID list, and fix any judge or simulated-user model across cells |
| The sweep dies mid-run | It was delegated to a subagent that exited, and the process tree was reaped | Launch from the main session as a background process |
| A restart accepts half-finished cells | The runner skips a cell whenever its results file exists | Skip only when the file holds the expected number of examples |
| Latency differs between early and late cells | They ran under different concurrency loads, and retry backoff inflates duration | Treat the TTLT (time to last token) plot as indicative; tokens and cost are unaffected |

The latency caveat is not a reason to hold back on parallelism. The guide runs every cell of every trial concurrently, noting that most harnesses already retry on 429s. For timing it prefers `agent_generation_seconds`, the agent's summed per-turn generation time, recorded alongside `passed`, `input_tokens` and `output_tokens`. Wall-clock time also counts backoff, user-simulator turns and tool execution.

For CLI evals, it suggests looking for `--save-to` or `--output-dir` before diffing a results directory, and reading tokens and cost from the harness's results file rather than from price tables.